**I've got a folder full of input files and my manager wants one spreadsheet out of them. Should I do that in Claude Chat or Claude Cowork?**

Use Claude Cowork, the mode in which you hand Claude a whole job and review what comes back. Cowork is the better choice over Claude Chat when two things are true: there is a clear deliverable, and the work touches your files or tools. Building a spreadsheet from a folder of inputs meets both conditions. Other jobs that pass the same test include producing a document, pulling together research from several places, and taking an action in your browser. Chat is the better fit for one-off questions and tasks without a spread of files or sources.